Per-completed-task latency is the basis for judging speed on the Claude API, and it is taken on the wait that an application's users actually feel. Four measures locate the origin of that wait. Time to first token covers the delay until the response starts. Time to first visible output runs until usable text or a tool call begins. Time to finish runs until the response is complete. Output speed, in tokens per second, is the delivery rate between the first and last token.